**My Claude API agent prototype has only bash and works fine. What signals that it's time to add dedicated tools?**

You started where the rule of thumb says to: bash first, for breadth. Promote an action to a dedicated tool, one with its own name and typed arguments, when you need to do one of four things with it:

- **Gate it**, such as requiring user confirmation on `send_email`.
- **Render it**, such as showing a question as a modal.
- **Audit it** through an action-specific hook.
- **Parallelize it**, such as marking read-only `glob` and `grep` parallel-safe.

Each depends on your harness, the code that handles Claude's tool calls, recognizing the action, and bash gives it only an opaque string. Actions with none of these needs can stay in bash.